"Research this topic and summarize it" is the entire prompt behind an insurance-claims startup's news agent, and the developer who wrote it wants a proper sequence of steps to replace it.

The Field monitor quickstart for Claude Managed Agents offers one. Its prompt, in the body of `agent.md`, takes a topic and a lookback window (default 7 days) and lays out five steps:

1. Search for posts in the window that match the topic.
2. Cluster them by theme.
3. Write up each cluster with a synthesis, its strongest sources and a "so what" line.
4. List the people whose posts drove the most discussion.
5. Write a dated digest page to Notion under the team's field-watch database.

The sequence runs from gathering through to delivery, so each run has a defined end product: a dated Notion page.